**Deciding where links open in an Android Zoom virtual-agent app**

Links in an Android virtual-agent integration raise two questions, which the Zoom plugin in Anthropic's knowledge-work-plugins repository groups under URL governance. One concerns `target="_blank"` links, and the plugin's advice reads: "Use multi-window callbacks for `target="_blank"` handling." The other concerns whether a link stays inside the app or goes out to the system browser. For enforcing that in-app versus system-browser policy, the plugin's guidance points developers to `shouldOverrideUrlLoading`.